To keep the cached prefix alive while updating an agent's instructions on the Claude API, leave the system prompt untouched, since any mid-session edit to it invalidates the prompt cache. Put the new instruction into the message list instead, by appending this to `messages[]`:

```
{"role": "system", ...}
```

This is a mid-conversation system message. Check that the model in use supports it, as only some do; where it is supported, it works without a beta header.